A platform team built a dashboard that checks every second whether anyone has changed the company's Claude Desktop settings. A second team's admin automation runs at the same time, and both have begun failing in bursts. Each team insists its own traffic is modest.

The limit isn't counted per team. Admin API requests share a per-organization limit of 100 requests per minute, and calls to `https://api.anthropic.com/v1/organizations/desktop_config`, the endpoint for the Enterprise Admin Console configuration, count toward it. Going over returns `429`.

Polling once a second uses 60 of those 100 requests, leaving 40 for everything else the organization sends to the Admin API. The team lowers the polling frequency and detects changes by comparing `version`, an integer that increases with every change. When a `429` does arrive, the client retries after the number of seconds in the `retry-after` header.